Prefix check testing is the last step in preparing Messages API code for append-only conversations on Claude Opus 5.6. Its job is to reveal leftover edits to `system`, `tools`, or earlier messages that would fail the check on resent thinking blocks. The test should run on Claude Opus 5.6. Projects on Claude Opus 5.5 can begin there, with two gaps in that run: it doesn't cover MCP tool lists or progress updates, the `thinking` blocks holding text between tool calls.